**I assumed the server Helm chart for self-hosted Claude Managed Agents would spin up Postgres for me. Doesn't it?**

No. In a Kubernetes install of self-hosted Claude Managed Agents (access comes through your Anthropic account team), the PostgreSQL database stays outside both Helm charts in the release archive. You supply PostgreSQL 16 or later that the cluster can reach.

The `cma-server` chart has two jobs: it applies the database schema to your database, and it runs two servers behind a Kubernetes Service. Those servers live in the namespace `cma-server`. The other chart, `cma-sandboxes`, runs a dispatcher and sandbox pods, and it includes no database either. You point the server at your own instance with `database.url` in the chart's values file.